Narrowing Claude's GitHub access from a whole GitHub organization down to a few named repositories looks like a removal, yet Claude Tag treats it as an addition. On a Bundle (the object that gives Claude repository access wherever it is attached in Slack), the narrowing swaps a wildcard entry of the form `owner/*` for individual names, and each name counts as added. Some Claude Enterprise organizations using the beta Claude Tag API can't add repositories and therefore can't make this swap. They are called organizations with restricted changes, a group that includes those storing data outside the US.